A platform engineer looks after three GitHub organizations. Developers in one of them report that the shared approval rules stopped applying on Tuesday, and none of the admins remembers touching a setting.

The Claude Compliance API activity feed keeps a record of this. When an admin changes the organization policy setting of Claude Approvals for one GitHub organization, meaning whether its policy applies or which repository holds it, the feed logs a `claude_code_approvals_org_policy_updated` activity:

```
GET /v1/compliance/activities?activity_types[]=claude_code_approvals_org_policy_updated
```

`github_account_id` is the numeric GitHub ID of the GitHub organization that the policy applies to, so she matches by number, not by name. The boolean `enabled` says whether the policy applies after the update. An activity for the affected organization with `enabled` set to false would explain the report, and its `actor` shows who made the change.